Three nearly identical functions sit in the setup module of a restaurant menu translation tool, one per cloud, each registering an encryption key with Claude Platform. The maintainer wants to collapse them and needs to know which arguments are shared.

In the Admin API's Python calls for customer-managed encryption keys (CMEK), `client.organization.external_keys.create()` is given a `display_name` and `geo="us"` for AWS KMS, Google Cloud KMS, and Azure Key Vault keys alike. The one part that varies is `provider_config`, the dictionary that identifies the key service and the key. A single function can take it as a parameter:

```python
import anthropic

client = anthropic.Anthropic()

def add_key(display_name, provider_config):
    return client.organization.external_keys.create(
        display_name=display_name,
        geo="us",
        provider_config=provider_config,
    )

external_key = add_key("<friendly-name>", {"type": "aws", "kms_arn": "<key-arn>"})
```

The client authenticates with an `org:admin` access token in `ANTHROPIC_AUTH_TOKEN`.